Step 1 of the use-case-triage skill in Anthropic's claude-for-legal privacy-legal plugin is called "Understand the activity." When a description is vague, Claude is instructed to ask questions before classifying. The questions cover which categories of data are processed, who the data subjects are (customers, employees or third parties), what the purpose is, whether data is newly collected or repurposed, whether a new or existing third-party vendor is involved, whether automated decision-making produces output that affects anyone, and whether deployment is internal only, customer-facing or public.